# OpenTelemetry tracing in the Anthropic SDK

An application that calls Claude can record that work in its own traces. With OpenTelemetry, the Anthropic SDK is able to emit spans, the individual entries of a trace, for two kinds of activity: every request that the SDK sends, and every tool use that the SDK's tool runner runs. In an observability platform, these spans appear nested within the application's traces.

Two components divide the work. The Anthropic SDK emits the spans inside the developer's application. The application's OpenTelemetry exporter then sends them to the observability platform.

## Platforms

The feature has stable status on each of these platforms:

- Claude API
- Amazon Bedrock
- Amazon Bedrock (bedrock-runtime)
- Claude Platform on AWS
- Claude Models on Google Cloud (Anthropic managed)
- Claude Models on Google Cloud (Google managed)
- Microsoft Foundry

## Models

Twenty models are supported. The table groups their IDs by family.

| Family | Model IDs |
|---|---|
| Fable | `claude-fable-5-2`, `claude-fable-5-1`, `claude-fable-5` |
| Mythos | `claude-mythos-5-2`, `claude-mythos-5-1`, `claude-mythos-5`, `claude-mythos-preview` |
| Opus | `claude-opus-5-6`, `claude-opus-5-5`, `claude-opus-5`, `claude-opus-4-8`, `claude-opus-4-7`, `claude-opus-4-6`, `claude-opus-4-5-20251101` |
| Sonnet | `claude-sonnet-5-6`, `claude-sonnet-5-5`, `claude-sonnet-5`, `claude-sonnet-4-6` |
| Haiku | `claude-haiku-5-5`, `claude-haiku-4-5-20251001` |

Two of the IDs carry a date suffix, `claude-opus-4-5-20251101` and `claude-haiku-4-5-20251001`. The other eighteen do not.